**Q: What has to be in place before starting Anthropic's three-step path to an AI-native SDLC?**

"The path to an AI-native SDLC" (December 17, 2026) says you are ready for Step 1, agreeing on targets, when six statements are true for at least one team:

1. The team uses Claude Code on real work every week.
2. Agents can read and check the codebase and ticket systems.
3. Claude Code sessions export telemetry to a system you already monitor.
4. Limits are set on what agents can reach.
5. The team is set up technically for success.
6. A directly responsible individual (DRI) or a specific team owns the rollout, and a senior leader has agreed to champion the overall initiative.